`match block.type:` is a compact way for Python code to handle a Messages API response that includes interleaved thinking, meaning reasoning between tool calls. The guard `if block.thinking` limits printing to thinking blocks that contain text. A `tool_use` block yields `block.name`, and a `text` block yields `block.text`. Here `response` comes from `client.messages.create` with `model="claude-opus-5-6"` and `thinking={"type": "adaptive", "display": "summarized"}`.

```python
for block in response.content:
    match block.type:
        case "thinking" if block.thinking:
            print(f"Thinking: {block.thinking}")
        case "tool_use":
            print(f"Tool call: {block.name}")
        case "text":
            print(block.text)
```